**Refactoring note: one Python function for every Claude image source**

A codebase had three near-identical functions for asking Claude about an image: one for encoded data, one for web links and one for uploaded files. They can be merged, because a vision request in the Anthropic Python SDK differs only in the `source` object of its `image` content block.

```python
import anthropic

client = anthropic.Anthropic()

def ask(source, question):
    return client.messages.create(
        model="claude-opus-5-6",
        max_tokens=1024,
        messages=[{
            "role": "user",
            "content": [
                {"type": "image", "source": source},
                {"type": "text", "text": question},
            ],
        }],
    )

# Embedded in the request body
ask({"type": "base64", "media_type": "image/png", "data": png_data},
    "Describe this image.")

# Hosted online
ask({"type": "url",
     "url": "https://platform.claude.com/docs/images/vision-example.jpg"},
    "Describe this image.")

# Uploaded to the Files API
with open("vision-example.jpg", "rb") as f:
    file_upload = client.files.upload(file=("vision-example.jpg", f, "image/jpeg"))
ask({"type": "file", "file_id": file_upload.id}, "Describe this image.")
```

The variable `png_data` stands for a base64-encoded PNG string that the caller already holds.

Each caller supplies different keys. Base64 uses `type`, `media_type` and `data`. The URL form shown uses only `type` and `url`. The file form uses `type` and `file_id`, and it requires the extra upload step first: open the image in binary mode, call `client.files.upload`, and read `.id` from the result.

Callers choose by location and frequency. A picture that is already online can be linked by URL, a picture needed again and again suits a `file_id`, and base64 puts the picture into the request itself. On Amazon Bedrock and Claude Models on Google Cloud (Google managed), the URL and file forms are unavailable and base64 is the only option.